An engineering consultancy runs several connections between Claude and its project servers, each built by a different team with a different way of handling certificates. The operations lead is making one spreadsheet of deadlines and wants a rule that holds everywhere.

For MCP tunnels in Claude Enterprise, the connect token gives her that rule. A tunnel install uses one of three certificate options: a setup token, your own certificate authority (CA), or your own server certificate. Under all three, the connect token's expiry date appears on the tunnel's page, and the token has to be replaced before that date, since requests fail once it expires.

An Owner or Primary Owner reads the date from **Organization settings > Tunnels** in claude.ai. A tunnel can hold more than one connect token, so the team deploys the replacement before an Owner revokes the old token.